**Q: Our storage layer normalizes text and drops fields it doesn't recognize before saving conversation history. Could that matter for Claude's thinking blocks during tool calls?**

Yes, exempt thinking blocks from that cleanup. When you post tool results to the Claude API with thinking enabled, include the entire thinking block that came with the tool request, unmodified and with its signature. A layer that rewrites the text or discards the signature would leave you unable to meet that requirement.

The signature is cryptographic, and the API uses it to verify that a thinking block is authentic. Save the block exactly as Claude returned it alongside the tool request, and send that same block back when you deliver the results.